# Self-Test: Four ID Prefixes in the Claude Tag Bundles API

The beta Claude Tag API for Claude Enterprise organizations uses a different prefix for each kind of object. A Bundle is a named set of access for Claude in Slack, and a Bundle target is one attachment of it. Answer each question before reading on. The code is Python, with `client = anthropic.Anthropic()`.

**1. You hold an ID that starts with `capp_`. What is it, and how do you read it?**
It identifies a Bundle. Pass it to `retrieve`:

```python
bundle = client.beta.organization.claude_tag.bundles.retrieve(
    "capp_011CZkZjLP1cWxj5EtMmdgbq"
)
```

**2. Where does an `slws_` ID come from, and what is it for?**
List Slack Workspaces supplies it. It names the workspace in an attach call:

```python
target = client.beta.organization.claude_tag.bundles.targets.create(
    "capp_011CZkZjLP1cWxj5EtMmdgbq",
    target={
        "type": "slack_workspace",
        "slack_workspace_id": "slws_011CZkZnWa7xPc3uJfZe5LgT",
    },
)
```

That attachment also reaches the workspace's channels, public ones included.

**3. Which prefix does `target.id` have, and why keep it?**
The prefix is `btgt_`. A later detach needs this ID together with the Bundle's ID. When the target is a channel, the object also includes `type` (`"slack_channel"`), `slack_channel_id`, and `created_at`.

**4. A new Slack channel has no `slch_` ID. Will attaching a Bundle generate one?**
No. Channels and workspaces have an API ID only when they are already set up in Claude Tag, and attaching a Bundle never sets a channel up. Slack's own channel ID is not the `slch_` ID.